A cleanup script that removes a chat's generated files one by one meets a limit in the Claude Compliance API. The `generated_files` array on a chat message holds two ID forms, and for one of them no standalone delete exists. Entries shaped like `claude_file_...` have their own deletion steps. The form that cannot be deleted by itself is `claude_gen_file_...`.